**Claap plugin reference: tools, write actions and access**

The Claap plugin in the Claude marketplace gives Claude tools for both reading and changing sales data held in Claap.

*Tools that retrieve or list data include:*

```
get_company        get_company_view     get_contact
get_contact_view   get_deal             get_deal_view
get_email          get_recording        get_recording_transcript
get_recording_view get_recordings       get_user
list_admin_automations   list_companies   list_company_fields
```

*Tools that create things include:*

```
create_admin_automation  create_company_field    create_company_view
create_contact           create_contact_view     create_deal_field
create_deal_view         create_recording_field  create_recording_view
```

*What Claude can change.* Claap's listing describes the plugin as able to act on what it finds. Claude can create AI fields (the structured fields into which Claap labels customer signals) and views, update contacts, and move a deal's stage, amount or owner. These changes are written straight through to the user's connected HubSpot.

*What Claude can reach.* No new Claap workspace is needed, since the plugin works with the one the user already has. In the listing's words, "Every call is scoped to one workspace and to your own permissions, so Claude sees exactly what you see in Claap." The same description adds that private spaces stay private. What the user is permitted to see in that single workspace therefore sets what Claude sees.